# How to create and schedule shortcuts in the classic side panel of Claude in Chrome

Claude in Chrome, the extension that lets Claude work in your Chrome browser, has two side panels. Your skills, plugins and connectors work in the Cowork side panel. If you are on an Enterprise plan, you have the classic side panel until an owner enables the Cowork one for you. In the classic panel, a repeatable workflow is saved as a shortcut, and the steps below apply to that panel.

## Option A: record a demonstration
1. Click the cursor icon in the menu bar, or type / in the chat bar and select "Record workflow".
2. Carry out the task, clicking, typing and narrating as you go. Claude watches your screen and listens to your voice.
3. When you finish, Claude generates the shortcut: a name, a prompt describing what you did, and the starting URL.

## Option B: convert a conversation
When you have completed a workflow across several chats, click **Convert to task** in the conversation header. The workflow is saved as a repeatable shortcut.

## Option C: save one prompt
Hover over a well-crafted prompt that you have already sent. An icon appears that saves the prompt directly as a shortcut.

## Put a shortcut on a schedule
Once the workflow runs reliably:
1. Create or edit the shortcut and toggle on **Schedule**.
2. Choose the frequency.
3. Set the date and time.
4. Select the model to use.

Claude runs the workflow at the time you specified and notifies you when it is done or needs your input.